# Worked example: tasks, syncs and shorthand in the productivity plugin

This walkthrough follows the example workflows in the README of the productivity plugin, part of Anthropic's knowledge-work-plugins repository.

**Adding work.** The user writes three commitments in one ordinary sentence:

```
You: I need to review the budget proposal for Sarah by Friday,
     draft the Q2 roadmap after syncing with Greg, and follow up
     on the API spec from the Platform team
```

Claude adds all three tasks, with context, to `TASKS.md`. That file is the plugin's markdown task list, which Claude reads, writes and executes against while tracking status, triaging stale items and syncing with external tools.

**Seeing the result.** The dashboard updates automatically. It is a local HTML file showing tasks on a board, together with a live view of what Claude knows about the workplace. A change can be made on the board or in the file, since they stay in sync.

**The morning sync.** The user runs the deep scan, a command that flags missed todos and suggests new memories:

```
You: /update --comprehensive

Claude: [Scans email, calendar, and chat for new action items]
        [Flags: "Budget proposal review is due tomorrow — still open"]
        [Suggests: "New person mentioned in 3 threads: Jamie Park,
         Design Lead — add to memory?"]
        [Updates stale tasks and fills memory gaps]
```

**Using shorthand.** Memory is the plugin's record of the user's people, projects and terminology. Once it is populated, the README says, Claude decodes shorthand with no clarifying questions or round trips. The request "ask todd to do the PSR for oracle" is expanded to name Todd Martinez (Finance lead), the Pipeline Status Report, and the Oracle Systems deal ($2.3M, closing Q2).